**Q: Every MCP event type has to support polling as a baseline, right?**

No delivery mode is mandatory, polling included. In SEP-3415, the MCP Events extension proposal created 2026-10-05 (protocol revision `2026-07-28` and later), each event type returned by `events/list` has a `delivery` field that holds any non-empty subset of `"poll"`, `"push"` and `"webhook"`. One type may offer a single mode while another offers all three:

```jsonc
{ "name": "email.received", "delivery": ["poll"] } // other fields omitted
{ "name": "incident.created", "delivery": ["webhook", "push", "poll"] }
```

The consequence for clients is that there is no guaranteed fallback. A client that cannot use any of the modes listed for an event type cannot subscribe to that type, so read `delivery` before planning a subscription.